**Narrowing a chat's messages to a time window**

To retrieve only messages from a certain period, a Claude Compliance API client gives the Get chat messages endpoint time bounds written in RFC 3339 date-time format. A lower bound is `gt` when the boundary moment is excluded and `gte` when it is included. An upper bound is `lt` when excluded and `lte` when included. These fields go inside the `created_at` query object to filter on creation time, or inside `updated_at` to filter on update time.